A 10-minute drive area drawn around every location, plus a search box where customers enter any address to find the nearest location: these two features make up the store locator described for a business with several sites. The example comes from the "What you can build" list on the Claude marketplace page for the Mapbox connector, which connects Claude to Mapbox's location infrastructure.